A checklist for a weather-alert service names the production cluster and the main office, each with an IPv4 address. The developer wants to know if that's enough before limiting the company's Claude organization to trusted networks.

It probably isn't. IP allowlisting (beta) covers the entire organization and denies covered requests from any address that's missing. To avoid a lockout, gather every network that servers, CI, and users connect from before saving:

- Data centers
- CI systems
- Offices
- VPNs
- Proxies
- Workers of any self-hosted sandboxes

For each network, record both its public IPv4 addresses and its public IPv6 addresses. The weather team's checklist still lacks the IPv6 side, plus any CI systems, VPNs, proxies, or sandbox workers that it runs. The network used to make the change belongs on the list too.